Halfway through planning a product launch, a user of a marketing copilot links a design vendor's MCP server. The developer wants those tools to join the running conversation, and wants the set of tools to remain the same on later turns.

A Claude API beta released on September 22, 2026 handles both goals. It needs two beta headers on the request:

- `inline-tools-2026-09-15`, which lets a `tool_addition` block in a mid-conversation system message carry a full tool definition
- `mcp-client-2026-09-15`, the MCP connector's header, which lets that definition be an MCP toolset

The response then records the tool list fetched from each server in an `mcp_tool_listing` block. When the copilot sends that block back on a later request, the list is pinned. Both headers are needed together, because the first one alone doesn't allow an MCP toolset as the definition.